The `user_profiles.create` method of the Anthropic Python SDK client registers an end customer with the Claude API and returns the new user profile. For a company that buys API access from you, pass `access_type="passthrough"`. An `application` profile, meant for a customer who uses your product, omits `access_type`. Write the returned `id` to your customer record, and let service instances read it from that record instead of each creating a user profile of its own.

```python
client = anthropic.Anthropic()

profile = client.user_profiles.create(
    access_type="passthrough",
    external_user_details={"reference_id": "cust-8f2a1c", "country": "US"},
)

print(profile.id)
```